**Q: I review permission changes before we upgrade Claude Code. What got tightened in 2.1.90?**

Claude Code 2.1.90 (April 1, 2026) tightened three areas.

First, it added `.husky` to the protected directories in acceptEdits mode.

Second, it hardened the PowerShell tool's permission checks. The fixes covered a trailing `&` background job bypass, an `-ErrorAction Break` debugger hang, an archive-extraction TOCTOU (time-of-check to time-of-use) issue, and degradation of deny rules in the parse-fail fallback.

Third, it removed `Get-DnsClientCache` and `ipconfig /displaydns` from auto-allow, with DNS cache privacy as the stated reason. Anyone used to those two commands being allowed automatically should know that they lost that status in this version.